**Q: Hi! New to this. If my Claude Managed Agents session on Bedrock uses S3 resources and something goes wrong while setting things up, where would I even find out about it?**

Watch for `session.error` events. In a Claude Managed Agents session on Amazon Bedrock (beta) that has an `s3_mount` or `s3_object` resource, these events report a mount or copy that failed, or a `working_directory` that cannot be created. That list is not complete: `session.error` events can report other causes as well, so your handler should not assume every error is one of those. The events matter because, in a session with such a resource, a Create Session request with `initial_events` does not wait for the sandbox and still creates the session when the sandbox does not start.